An electric car dealership offers insurance through its website chat, and the prototype stalls when buyers ask what the policy covers for their new vehicle. The developer has written a greeting and a topic rule but has given the assistant none of the policy details.

Anthropic's example car insurance chatbot, built with Claude, has a "product information" task for this. It covers four things: providing information about electric vehicle coverage, answering questions on unique electric vehicle insurance needs, answering follow-ups about the quote or insurance details, and offering links to sources when appropriate.

Providing coverage information requires that Claude have the necessary information in its context. That might imply that a RAG (retrieval-augmented generation) integration is necessary, though not in every case. The dealership's developer must therefore get the coverage details into Claude's context and judge whether RAG is needed to do so.